**Alerting on new connector requests**

A notifier that watches the Compliance API's Activity Feed can announce that a Claude Enterprise member requested a connector in claude.ai, and it can say who, because the member is the actor. It can't name the connector from the event alone, as the event doesn't identify it. Match on the activity `admin_request_created` whose `request_type` is `enable_connector`, using a key scoped with `read:compliance_activities` or `read:org_audit`.